**What does DoorDash hope to use Cowork for besides sorting email?**

Andy Fang, co-founder and CTO of DoorDash, said in his Office Hours interview with Boris Cherny that the company was "just scratching the surface" of what Cowork can do outside email-triage use cases. His example came from sales, where teams have to do outreach to tens of thousands of merchants, which he described as a lot of manual work. Fang said it would be "super powerful" if AI could streamline that outreach and make it more accurate, vetted and consistent. He framed this as a possibility at an early stage for knowledge work.